**Auto-connect** (`oauth.autoConnect`) in Claude Desktop 20.10192.0 or later works with AD FS to sign Windows users in to a managed MCP server without a click. In the server's entry, enter the address that ends in `/adfs` in **Authorization server**, or fill in **Authorization URL** and **Token URL**. On each device, use the Group Policy setting **Site to Zone Assignment List** to put the federation service address, such as `https://adfs.example.com`, in the Local intranet zone. The AD FS server also has to be configured to accept the Windows sign-in.